**Choosing how to share a Claude project**

First confirm that sharing is possible. It requires a Claude Team or Enterprise plan, and it assumes that admins have left public projects and project sharing enabled, since they can turn off either. The project must also be a classic one; the new version of projects (beta) is private to its creator and offers no sharing.

Next, decide who needs the project.

- **Everyone in the organization:** choose Public when you create it. All members can then view and use it.
- **Selected colleagues:** choose Private, which limits viewing and use to invited members. Click "Share" beside the project name and add people by name or email address. For a long list, paste the email addresses into the Add people or groups field. Invitees receive the project and its knowledge base, while your chats stay private unless you share them.
- **An existing group:** on Enterprise plans, group sharing (beta) replaces one-by-one invitations. An admin must first enable "Share resources with this group" in the group's visibility settings. After that, click "Share", type the group name in the Add people or groups field, select the entry marked Group with a group icon, set the permission and click "Share".

Finally, match the permission level to the work. Pick "Can view" for people who will read the contents, knowledge and instructions and chat in the project without changing it. Pick "Can edit" for people who will maintain instructions and knowledge, update member settings and contribute. On Enterprise plans editors can add project tags too, and because tag names and values are visible to every user in the organization, tags should hold no sensitive information.